Summarizing how a rival positions itself takes two fill-in sentences covering who the product is for, what problem they have, which category it belongs to, what benefit it offers and how it differs from an alternative. The wording is "For [target customer] who [need/problem], [Product] is a [category] that [key benefit]. Unlike [competitor/alternative], [Product] [key differentiator]." It is completed once per competitor, and it is the positioning statement template in the competitive-brief skill of Anthropic's product-management plugin.